**Is a stop reason a kind of error in the Claude Messages API?**

*I'm just starting out. Values like `max_tokens` and `refusal` sound like failures. Should I log them as API errors?*

They belong to a different category. A `stop_reason` is part of the body of a successful response: the response contains a message, and the field indicates why generation stopped normally. Even `refusal` arrives as an ordinary HTTP 200 response.

An error is a failed request. It has an HTTP status code in the 4xx or 5xx range, indicates a failure in processing the request, and contains error details. A response truncated at `max_tokens` is therefore a success that you inspect through `stop_reason`, while a 429 for an exceeded rate limit is an error.